An email reply often has to account for earlier threads, what is on the calendar and what was recently decided. Drafts that reflect all three come from Claude in Outlook, the Outlook add-in in Claude for Microsoft 365. Sorting through new messages is covered too: Claude triages incoming mail with context drawn from the user's other work.